**Shared task list in Claude Code agent teams**

The shared task list is one of the ways members of a Claude Code agent team share information. Agents that have the Task tools can see the status of tasks on it and claim available work. In a session that has those tools, Claude Code adds `TaskCreate`, `TaskGet`, `TaskList`, and `TaskUpdate` to the tools of an in-process teammate spawned from a subagent definition. Agent teams are experimental and need `CLAUDE_CODE_EXPERIMENTAL_AGENT_TEAMS=1`.